An operations director with no legal training has a final vendor AI agreement and asks Claude whether she can go ahead and sign it.

The `/vendor-ai-review` skill in Anthropic's `ai-governance-legal` plugin (`anthropics/claude-for-legal` repository) places a gate at this point. Before recommending signature of the version the company will execute, Claude is told to read `## Who's using this` in `~/.claude/plugins/config/claude-for-legal/ai-governance-legal/CLAUDE.md`. If the Role there is Non-lawyer, Claude says:

> "Signing this vendor AI agreement has legal consequences. Have you reviewed this with an attorney?"

The skill instructs Claude not to proceed past the gate without an explicit yes. The gate is limited to signature. Review and redline drafts prepared for attorney consideration do not require it, so the director can still get a review or draft redlines to take to a lawyer.